**Q: First project with Claude here. How do I turn on web search for a normal API call? Is there a top-level flag, and where would a cap on searches go?**

In the Messages API (`/v1/messages`), web search is a tool. You enable it by adding a `web_search` tool to the `tools` of your request.

Its settings go on that tool entry. That includes `max_uses`, which limits how many times the tool may be used, along with domain lists and `user_location`.

Three versions of the tool exist. `web_search_20250305` is basic search. `web_search_20260209` adds dynamic filtering, where Claude 4.6 and later models and Claude Mythos Preview can run code to filter results before they reach the context window. `web_search_20260318` adds response inclusion control for agentic workflows.